**Long-running sessions in Claude Code 2.1.224**

A Claude Code session that runs for a long time tends to meet two things repeatedly: subagents, the additional agents that a session spawns, and compaction, the step that condenses the conversation and leaves a boundary between earlier and later history. Version 2.1.224 changed how both play out.

Earlier versions capped a session at 200 subagent spawns, after which it refused new agents. That cap was removed in 2.1.224. The removal covers only the per-session total, and the limits on concurrency and on depth remain in force.

Fullscreen mode used to retain only the most recent interval of pre-compaction history in its scrollback. After 2.1.224 it keeps the full pre-compaction history, even across repeated compactions.

Remote Control, which attaches web and mobile clients to a session, was brought into line. Those clients had experienced compaction as a silent pause, and they now see its progress and the post-compaction boundary. A reset with `/clear` reaches attached clients too. When compaction or `/resume` causes a fresh session to be created, the stale server session is archived instead of staying listed as a dead entry. A failed connection, formerly signalled only by an 8-second toast, now leaves a persistent indicator with details and a reconnect shortcut.

A last change removed an interruption for users under managed settings. Logging in again or switching organizations no longer brings back the approval prompt when the organization's settings are unchanged.